**Q: Persistent container, Claude Agent SDK, many users. How do requests reach the right agent?**

Through an endpoint on the container. In the long-running session pattern, where persistent containers serve ongoing work, the container exposes an HTTP or WebSocket endpoint. It then maps each active session to a long-lived query and to the `claude` CLI subprocess behind that query.

That subprocess exists because the Claude Agent SDK spawns a separate `claude` CLI process when your code calls `query()` and talks to it over stdio. It doesn't listen on the network. Your application accepts client requests on the HTTP or WebSocket port and calls the SDK internally, using the session-to-query mapping to reach the right subprocess.